Seeing a Claude integration run in a real workflow is the purpose of two live product demos that Anthropic offers in webinar form. In them, Solve Intelligence and Blitzy show how Claude has been built into the products they make. Both demos are part of the on-demand session called "Building Products on Claude Opus 4.7," where a member of Anthropic's Applied AI team also appears.